# Authorization in QuickDesign's MCP server

QuickDesign exposes its tools to chat clients through a remote server that speaks MCP, the Model Context Protocol. Access is granted by an OAuth 2.1 flow, in which the user logs in to QuickDesign and consents, and the client receives a token. The quickdesign skill's MCP reference in the anthropics/claude-plugins-community repository describes the sequence for claude.ai.

Discovery comes first. QuickDesign serves the endpoint `/.well-known/oauth-authorization-server`, and claude.ai's custom connector uses it to find the authentication automatically.

Login and consent follow. Once the connector is added, claude.ai opens a popup to `my.quickdesign.io/mcp/authorize`. A user who is not already logged in enters their normal QuickDesign email and password or uses a magic link. The consent screen then shows the scopes, meaning the permissions being requested, in these words: "Search Spy Brands library, view ads, look up models / costs, list your designs". Spy Brands is QuickDesign's competitor ad library. The screen asks the user to Allow or Deny.

The token is the last stage. After Allow, claude.ai gets it in the background, and a green connector marks the result.

Proving this machinery is the stated purpose of the first release. Phase 1 ships read-mostly tools so that QuickDesign can get the OAuth and transport plumbing battle-tested before it adds paid generation, and each of the 10 tools in the skill's MCP table is priced at 0.

The server is not limited to Claude clients. For a user who asks about ChatGPT, the reference says MCP works there too and notes that most MCP-aware clients support OAuth.